Before approving a review of his marketplace's seller assistant, a product manager named Diego asks which aspects will actually be examined.

The `/review-commerce-agent` command in the commerce-builder plugin for Claude Code (anthropics/commerce-agents) builds a map with ten rows:

1. Loop: who owns a conversation, whether one model, a router or a hand-off.
2. Rules: where each rule lives.
3. Tools: the list, and whether any places an order, charges or applies a change.
4. Request: what varies within a conversation, where the cache marks are, and what turn two's usage reports.
5. Content: what text reaches the model and what is done to it first.
6. Writes: what id a write accepts and what caps it.
7. Figures: what ties a fact or metric to a read.
8. UI: how a component reaches the frontend.
9. Sessions: where the principal is bound and what is kept.
10. Evals: what runs before a prompt or tool change ships.